Each of these three values earns a 400 when you create or update an `environment_variable` credential in a Claude Managed Agents vault:

```json
"injection_location": { "header": false, "body": false }
"injection_location": null
"injection_location": { "header": true, "body": null }
```

The first leaves the secret with no enabled location, and a credential needs at least one. The other two send an explicit `null`, which is refused for the object and for either field, and the remedy is to drop that key from the request. Both requirements apply to `injection_location`.